**Retention has run out on everything in the old bucket. Does that clear it for removal?**

*We moved our Enterprise Frontier Safeguards (EFS, beta) workspace to a different Amazon S3 bucket a while back.*

That's one of two conditions. The old bucket, along with Anthropic's access to it, stays until everything inside is past the retention period and the bucket no longer appears under **Storage destinations**. You'll find that list on the Data retention page in the Claude Console, with **Organization** selected at the top. If the bucket is still listed, keep both.

The rule is identical for a team that stops using customer-owned storage altogether. Don't expect an empty bucket at the end, either: some objects stay in it after both conditions are met.